**I installed a Claude Code plugin and it doesn't seem to do anything. Where do I even start?**

Check its state before you change anything. The first question is whether the plugin is both installed and enabled. Inside a running Claude Code session, type `/plugin` and open the **Installed** tab, then look for the plugin in the list and confirm that it's enabled.

You can get the same list from your shell without starting a session:

```shell
claude plugin list
```

That command prints each plugin's version, its scope, and its status. A plugin that's turned on shows `Status: ✔ enabled`. Once you've confirmed that, move on to the **Errors** tab in the `/plugin` panel.